# Worked example: correcting memory and instructions in Claude Desktop on 3P

Priya uses Claude Desktop 20.10192.0 on third-party (3P), where her company's inference provider serves Claude and sessions run on her laptop. Her configuration turns on the Claude tab. She has moved to a new team and wants Claude's stored context to reflect that.

**Reviewing notes.** Memory notes are short files that Claude writes about her preferences and projects. She opens **Settings > Your Claude** and clicks **Open** beside **Claude's memory**. Every note shows a summary and its last update time, with project notes listed under each project's name. She edits one note by hand and deletes another. On a version before 20.3155.0, her laptop would also have to be able to run Claude's virtual machine for this page.

**Delegating the rest.** Version 20.10192.0 or later adds a box to this page. Priya types, "I'm on the logistics team now; update anything about my old team." Claude can add, edit, or delete notes in response. To do so, the app sends the list of notes, plus the notes that Claude reads, to the inference provider.

**Editing instructions.** Back in **Settings > Your Claude**, the **Instructions for Claude** box shows text that she once entered under **Global instructions**. When she saves, the app keeps that text in the box and empties the `CLAUDE.md` file that held it.

**Changing instructions from a chat.** Later she asks Claude in a chat to add "Use metric units" to those instructions. Claude displays the change on a card, and nothing is saved until she clicks **Apply**. This needs 20.10192.0 or later, works in tasks too, and is unavailable in a HIPAA-ready organization on the Enterprise Admin Console or when `disabledBuiltinTools` contains `mcp__cowork__propose_setting_change`.